# Briefing: Playing and Converting Raw Zoom Meeting SDK Files with FFmpeg

**Main point.** Raw YUV video and PCM audio saved from the Zoom Meeting SDK on Linux contain no headers. The Linux reference in the partner-built Zoom plugin (anthropics/knowledge-work-plugins) therefore states the format explicitly in every FFmpeg command.

**What the audio is.** The SDK's `AudioRawData` class holds uncompressed PCM that is 16-bit and little-endian. The typical sample rate is 32000 Hz, in mono (1 channel) or stereo (2 channels). `GetSampleRate()` reports the rate in Hz, `GetChannelNum()` the channel count and `GetBufferLen()` the length in bytes, each as a `uint32_t`. The audio buffer itself comes from `GetBuffer()` as a `char*`. The commands below use 32000 Hz and one channel.

**Playback.** The video dimensions should be changed to match the actual output.

```bash
ffplay -video_size 640x360 -pixel_format yuv420p -f rawvideo video.yuv
ffplay -f s16le -ar 32000 -ac 1 audio.pcm
```

**Separate conversions.** The first command produces an MP4 and the second a WAV file.

```bash
ffmpeg -video_size 640x360 -pixel_format yuv420p -f rawvideo -i video.yuv -c:v libx264 output.mp4
ffmpeg -f s16le -ar 32000 -ac 1 -i audio.pcm output.wav
```

**Combined output.** Each input keeps its own format flags, and the result is a single MP4 encoded with `libx264` for video and `aac` for audio.

```bash
ffmpeg -video_size 640x360 -pixel_format yuv420p -f rawvideo -i video.yuv \
       -f s16le -ar 32000 -ac 1 -i audio.pcm \
       -c:v libx264 -c:a aac -shortest output.mp4
```